**`stream.try_next()` on a Managed Agents event stream (Rust)**

`try_next().await?` yields the next event from a stream opened with `events.stream(&session.id)` in the beta Claude Managed Agents API. A `while let Some(event)` loop around it matches the variants of interest and passes the rest to `_ => {}`. The stream carries only events that happen after it was opened, so it has to exist before the user message goes out.

```rust
use anthropic::types::beta::sessions::events::BetaManagedAgentsStreamSessionEvents as Event;

let events = client.beta().sessions().events();
let mut stream = events.stream(&session.id).await?;
// Send the user message here, after the stream is open.
while let Some(event) = stream.try_next().await? {
    match event {
        Event::SessionStatusTerminated(_) => break,
        _ => {}
    }
}
```